**I'm on Windows. Last I heard, only Mac and Linux Claude Code sessions could talk to each other. Any change?**

Yes. Cross-session messaging, which lets one Claude Code session send messages to another, reached Windows in version 2.1.239 on August 21, 2026. Sessions across your machines could then message each other with `SendMessage` and find each other with `ListAgents`, as on macOS and Linux.

That release improved discovery too. `ListAgents` began telling a session its own name, which is the name peers use to message it. Both `ListAgents` and `/list-agents` also started listing your live teammates. Earlier they showed only subagents and other sessions, so a teammate you could reach appeared to be absent.